By default, a streamed Claude API request buffers and validates every tool parameter value before the client sees it. This standard buffered streaming applies to any tool whose definition says nothing about fine-grained tool streaming (unbuffered, unvalidated delivery), provided the request does not send the `fine-grained-tool-streaming-2025-05-14` beta header. The optional field whose omission produces this default is `eager_input_streaming`.